**Q: New to MCP tunnels. To switch certificate options, can I rerun setup in the folder I already have, with the same name?**

Use a new directory and a different install name. In Claude Enterprise, changing an MCP tunnel's certificate option means building a second install to replace the first, and working in a fresh directory keeps the first install's files from being overwritten. The first install's name and directory are still needed later, because you use them to remove it.

Once you've chosen the second install's name, use it in every step and command for that install. Where a command shows the name `mcp-tunnel`, put the second install's name in its place.